**Would switching to the top-level `cache_control` option rescue my Claude prompt? Blocks 1 to 5 are constant and block 6 differs per call. Python SDK.**

It won't. Automatic caching, the top-level `cache_control` field, places the breakpoint on the last cacheable block, and in your layout that is block 6, the one that changes. Use an explicit breakpoint on block 5, and every subsequent request reads the cached prefix:

```python
client = anthropic.Anthropic()

response = client.messages.create(
    model="claude-opus-5-6",
    max_tokens=1024,
    system=[
        {"type": "text", "text": block_1},
        {"type": "text", "text": block_2},
        {"type": "text", "text": block_3},
        {"type": "text", "text": block_4},
        {"type": "text", "text": block_5, "cache_control": {"type": "ephemeral"}},
    ],
    messages=[{"role": "user", "content": block_6}],
)
```

The variables hold your text. Claude Opus 5.6 has a minimum cacheable prompt length of 512 tokens on the Claude API.